**How do we prove we're a nonprofit to get the Claude discount?**

Complete a short verification form with Goodstack, the partner that Anthropic uses to confirm nonprofit status. For the Claude Team plan, validation takes 2–3 minutes. If something goes wrong during verification, contact Goodstack.

For Enterprise nonprofit pricing, contact Anthropic's sales team. Choose the email address for the form with care, because later steps depend on it. On a Team plan that is already paying full price, for instance, an owner applies nonprofit pricing while signed in with the email address used for verification.